Kofi is a data engineer whose company gave him a Claude Console login. He has never generated an API key, and he assumes that he must create one before Claude Code will let him in.

That step is optional. Claude Console is one of the account types that Claude Code accepts, and Console users log in with their Console credentials. They can sign in with or without creating an API key. Kofi runs `claude` in his terminal, logs in with his Console credentials in the browser window that opens on first launch, and presses `Enter` after `Login successful` appears.

One limit matters if he later uses two Console accounts. Claude Code stores a Console sign-in without an API key outside the configuration directory, so separate `CLAUDE_CONFIG_DIR` directories don't keep two such sign-ins apart.